`CMA_SANDBOX_MAX_IDLE` in the old `.env` sets how long you wait before stopping sandboxes in a Docker Compose upgrade of self-hosted Claude Managed Agents. After sessions finish, wait 1 minute longer than its value, 2 minutes by default, so idle sandboxes save their memory store files. Then run this in the old Compose directory, adding `cma-egress` if you use the egress gateway:

```bash
docker compose stop sandbox
```

Leave the rest of the stack running, because the backup needs its database.